# Five mistaken beliefs about Claude structured outputs schemas

Structured outputs on the Claude API cover JSON outputs (a JSON Schema shapes Claude's response) and strict tool use (`strict: true` on a tool). Some rules and limits differ on Claude 5.5 and earlier models.

**"A schema is compiled once and never again."** The API compiles a JSON output schema ahead of Claude's run and repeats the work after any change, even a reworded `description`. The identical schema can be compiled again too. With a large schema, this step can add latency.

**"The tool count is the only ceiling."** It is the only explicit one: 256 tools with `strict: true` per request. Two further guards against excessive compilation time exist: internal limits on how large the compiled schemas may be, and a last-resort compilation timeout of 180 seconds.

**"Staying under 256 strict tools rules out a complexity error."** A request can respect that number and still receive a 400 with the message `Schema is too complex for compilation.` The message reports that the schemas, taken together, are more complex than the API can compile efficiently.

**"If the API accepts my object, Claude can fill it freely."** `additionalProperties` must be `false`, so the response holds only keys you declared, either in `properties` or as fields of the class or schema handed to the SDK. This schema is accepted, yet `{}` is its only possible output:

```json
{ "type": "object", "properties": {}, "additionalProperties": false }
```

Leaving `properties` out altogether has the same result.

**"Every SDK rejects a map type."** A map, dictionary, or record type declares no keys. The Java and Ruby SDKs raise an error for one. The Python and TypeScript SDKs send it along as an object with empty `properties`.